A union representative has volunteered to run an afternoon workshop on AI for the teachers in her building. Making a checklist, she writes down three things she assumes she must create herself: something to show on the screen, notes for what to say, and a handout for the participants.

All three already exist in the kit from the Claude Academy course "AI Fluency for pK-12: Train the Trainer." The kit has three ready-to-use pieces. The deck is the workshop she projects. The facilitator guide holds the key points and activity setup for each slide. The learner workbook is the companion she hands to the teachers. Her checklist maps one to one onto the kit, so she can open the deck, read the guide and distribute the workbook.